**No extra request is needed when answers are already owed**

Whenever Claude's latest response contains tool calls, delayed output from an earlier slow call travels in the message that answers them. Responses with a still-unanswered server tool call or MCP connector call follow different handling. Here `toolu_02` is a call to the `wait` tool and `toolu_01` is a test run:

```json
{"role": "user", "content": [
  {"type": "tool_result", "tool_use_id": "toolu_02", "content": "A result arrived."},
  {"type": "tool_result", "tool_use_id": "toolu_01", "content": "227 passed, 1 failed: test_login"}
]}
```

For async tools on the Claude API, that second block is the late result.